**Q: What fields come back for each destination when I list telemetry destinations with Anthropic's Terraform provider?**

Every entry in the `items` list of the `anthropic_beta_telemetry_destinations` data source has ten read-only attributes:

- `id`: the destination's unique ID (`tdst_...`).
- `display_name`: a human-readable name, null when none was set.
- `created_at`: the time the destination was created.
- `updated_at`: the time of the last change to its configuration or state.
- `endpoint_url`: the base URL of its OTLP/HTTP endpoint.
- `header_names`: the names of its registered request headers.
- `state`: whether it receives deliveries.
- `traces`: its settings for the traces it receives.
- `workspaces`: which of the organization's workspaces it covers.
- `delivery_health`: its most recent delivery results.